A sync job for an event-ticketing platform crashes on some Access Transparency events from the Compliance API's Activity Feed. The developer's code checks whether the log position is `null`, but on these events the lookup fails outright because the key is missing.

The field is `transparency_log_leaf_index`, which points to an event's leaf, its entry in the transparency log (beta, for eligible Access Transparency customers). On `GET /v1/compliance/activities`, an event with no leaf omits this key entirely. It is not sent with a `null` value.

The fix is to read the field in a way that tolerates a missing key. A robust verifier then sends both cases, key absent and value `null`, down the same code path.